A company reaching Claude through Claude Models on Google Cloud can have the SDK retry refusals on a list of models whether it uses the Anthropic managed or the Google managed version. The same holds for Microsoft Foundry, for Amazon Bedrock and Amazon Bedrock (bedrock-runtime), for Claude Platform on AWS, and for the Claude API. All seven label the capability as beta. It is called client-side fallback and runs as SDK middleware.